**When the server does have to parse the request body**

Sofia's TypeScript MCP server for a recipe library, listed as a Claude connector, uses lazy authentication, and her setup needs a body parser on `/mcp` for it. She is now adding file transfers and has read that body parsers cause trouble on that route.

Lazy authentication is the one exception to the rule against a body parser on `/mcp`. For a server that supports Claude file transfers through the experimental File Uploads and Downloads extension (expect breaking changes), Sofia makes two changes. First, she raises the limit, since `express.json()` refuses a call over 100 KiB by default:

```ts
app.use("/mcp", express.json({ limit: "4mb" }));
```

Second, she adds an Express error handler that doesn't log the request. Express can otherwise log a call that the parser can't read, including the upload's `requestState`. She still avoids `createMcpExpressApp()`, which adds its own `express.json()`.